A community radio producer needs a weather break added after the second item of the morning rundown, and a station ID placed at the very top. The developer's assistant can so far only append to its saved file. The memory tool on the Claude API, which keeps files under `/memories` through the application's handler, has an `insert` command for adding text by line position:

```json
{
  "command": "insert",
  "path": "/memories/rundown.txt",
  "insert_line": 2,
  "insert_text": "- Weather break\n"
}
```

The handler places `insert_text` after the line numbered `insert_line`, so this entry follows line 2. A value of `0` puts text at the beginning of the file, which suits the station ID. Valid values run from `0` through the file's line count. On success, the recommended reply is `"The file {path} has been edited."`